The 30-day data retention requirement applies to Claude Fable 5.2. On the Claude API, a request for this model returns a 400 `invalid_request_error` if the organization or workspace lacks 30-day retention. The model isn't offered under a legacy zero data retention (Legacy ZDR) arrangement unless Anthropic expressly authorizes it. Claude Opus 5, by contrast, is available under Legacy ZDR, so this is a difference to check when migrating from it.